**A `.mcp.json` entry for a stdio server with no API key in it**

`.mcp.json` is the file where Claude Code saves project-scope MCP servers for everyone who clones a repository. This example defines a room booking server named `rooms`, built with the MCP Python SDK:

```json
{
  "mcpServers": {
    "rooms": {
      "type": "stdio",
      "command": "uvx",
      "args": ["--from", "mcp[cli]==2.4.0", "mcp", "run", "path/to/server.py"],
      "env": { "ROOMS_API_KEY": "${ROOMS_API_KEY}" }
    }
  }
}
```

The entry sits under `mcpServers`. Its `type` is `stdio`, `command` and `args` together form the command that starts the server, and `env` names the environment variable `ROOMS_API_KEY` instead of storing the API key itself.